To follow one subagent in a Claude Managed Agents (beta) multiagent session, read the events of its own thread, since the session-level stream condenses subagent activity. One endpoint lists the events and another streams them, with `{sid}` as the session id and `{tid}` as the thread id:

```http
GET /v1/sessions/{sid}/threads/{tid}/events
GET /v1/sessions/{sid}/threads/{tid}/stream
```

In the Python SDK these are `client.beta.sessions.threads.events.list(thread_id, session_id=...)` and `client.beta.sessions.threads.events.stream(thread_id, session_id=...)`.